If an agent should know about a skill from its first moment in a session, keeping that skill inside a package folder won't achieve it. Claude Managed Agents (beta) may still surface the skill later, once the agent reads files in that part of the mounted GitHub repository, but it makes no announcement at startup. The cause is location: only the root `.claude/skills` directory is announced at session start, and a `.claude/skills` directory elsewhere in the repository is not.